**`cleanup()`**

`cleanup()` is the final call in the runtime flow that the Zoom plugin for Claude recommends for React Native apps using the Zoom Meeting SDK. The app calls it on app shutdown or on logout. It is step six, listed after the step in which the native Meeting SDK UI and session run. The Zoom plugin is partner-built and is kept in the anthropics/knowledge-work-plugins repository on GitHub.